# Decision Guide: Which Tab Holds This Data?

Anthropic's financial-services GitHub repository includes an Investment Banking plugin whose datapack-builder skill has Claude produce Excel data packs. Absent explicit instructions to the contrary, the workbook has eight tabs in this order: Executive Summary, Historical Financials (Income Statement), Balance Sheet, Cash Flow Statement, Operating Metrics, Property/Segment Performance (if applicable), Market Analysis and Investment Highlights. For data that falls outside the three financial statements, these questions point to a tab.

**Is it a non-financial measure of the company's operations?** Use Tab 5, Operating Metrics. Its contents vary by industry and can include unit volumes, customer counts, locations, capacity utilization, market share, customer retention or churn rates and industry-specific KPIs (key performance indicators). Productivity measures such as revenue per employee, per store or per unit also sit here.

**Does it describe one business unit, property or segment?** Use Tab 6, Property/Segment Performance, which exists only if applicable. It takes segment revenue and profitability, key metrics by location or product, segment-specific KPIs and comparative performance analysis. Format revenue and EBITDA (earnings before interest, taxes, depreciation and amortization) as on the financial tabs, and give operational metrics number format.

**Is it about the industry or competitors?** Use Tab 7, Market Analysis, which supplies industry context and competitive positioning. Market size and growth trends, the competitive landscape, market share analysis, industry benchmarks and peer comparisons belong here, along with the regulatory environment if relevant. This tab combines narrative text with tables, and market data must be cited to where it came from.

Market share is listed twice: as a metric on Tab 5 and as an analysis on Tab 7.